**Q: We made a plugin required for our organization on claude.ai, and I remember Claude Code telemetry showing it as `user-install`. Does it still mislabel admin-pushed plugins that way?**

Not from v2.1.246 on. The `enabled_via` attribute on Claude Code's `claude_code.plugin_loaded` OpenTelemetry event, logged per enabled plugin at session start, says how the plugin was enabled. Its values are `"default-enable"`, `"org-policy"`, `"admin-install"`, `"seed-mount"` and `"user-install"`. A plugin set to required or auto-install in **Organization settings** on claude.ai is reported as `"admin-install"`. What you remember matches older builds: before v2.1.246, Claude Code reported those plugins as `"user-install"` or `"seed-mount"`. If your fleet still includes versions earlier than v2.1.246, expect both labelings in your data.